**Where do I put `isolatePeerMachines: true` so Claude Code respects it? Managed policy at my company has it `false`.**

Three places work: the `--settings` flag, your user file `~/.claude/settings.json`, and the project local file `.claude/settings.local.json`. A `true` from any of them is honored even though a managed source, meaning settings your organization deploys, sets the key to `false`. `isolatePeerMachines` is one of a few restrictive keys exempt from the usual rule that managed settings override everything. The shared project file, `.claude/settings.json`, is not among the sources for this exception.

To apply it for one session only, pass it on the command line:

```bash
claude --settings '{"isolatePeerMachines": true}'
```